Passengers of a Baltic ferry operator write mostly in Finnish, with steady streams in Swedish and Estonian. A single Claude API classifier routes all of them. The Tallinn office feels that it receives more misdirected tickets than Helsinki does, but the developer's report pools every language together.

Multilingual handling is the success criterion to add. It assesses how accurately Claude routes tickets in multiple languages, and it is measured by computing routing accuracy across the different languages. Routing accuracy here is the percentage of tickets that reach the right team or person on the first try. The developer splits the test tickets by language, treats Finnish as the primary language, and compares the others with it. For Claude ticket routing, the suggested aim is no more than a 5–10 percent drop in accuracy for non-primary languages.